A developer building a tool that translates appliance manuals raises the output cap for a very long manual, and the call to Claude now ends in a `ValueError`.

This is a guard in the Anthropic Python SDK. When a non-streaming request is expected to need more than approximately 10 minutes, the SDK raises `ValueError`. Either of two changes switches the check off: passing `stream=True`, or overriding the `timeout` option on the client or on the request.

```python
from anthropic import Anthropic

# Client level, in seconds
client = Anthropic(timeout=1800.0)

# Request level: client.with_options(timeout=1800.0).messages.create(...)
```

Streaming is worth considering first for a job of this length. A longer timeout silences the error, but some networks still drop idle connections, which can leave a non-streaming request with no response.